Brex customers collectively save $56.5 million in salary costs annually, according to Anthropic's case study on Brex's use of Claude in Amazon Bedrock. The study also gives a per-team figure: for an individual finance team, auto-generated receipts and documentation save an average of $21,500 in salary costs and 204 hours per year.